**We've tagged a matter as clean-team in the corporate-legal plugin. Where do the details of that restriction get written down?**

They belong in the "Notes on confidentiality" section at the end of the matter's `matter.md` file. The matter-workspace skill in Anthropic's claude-for-legal repository offers three confidentiality levels: standard, heightened and clean-team. For the latter two, the template asks for three things:

```markdown
## Notes on confidentiality

[If heightened or clean-team, describe why. Who may see matter files. Whether cross-matter context is permissible even if globally on.]
```

The last item refers to the `Cross-matter context:` flag in the practice-level CLAUDE.md, which governs reading across matter folders. The note states whether such reading is acceptable for this matter even when that global flag is on.